New hires at a game studio wait a day for someone to grant them access to the project that generates character dialogue. The tools engineer wants the onboarding bot to do it.

The Claude Platform Admin API can add an organization member to a workspace, the unit that separates one project or team from others. This Anthropic Python SDK example reads an `org:admin` access token from `ANTHROPIC_AUTH_TOKEN`, with `ANTHROPIC_API_KEY` unset:

```python
import anthropic

client = anthropic.Anthropic()

member = client.organization.workspaces.members.add(
    "wrkspc_01JwQvzr7rXLA5AGx3HKfFUJ",
    user_id="user_01WxYzAbCdEfGhJkMnPqRsTu",
    workspace_role="workspace_developer",
)

print(f"user_id: {member.user_id}")
print(f"workspace_role: {member.workspace_role}")
```

The workspace ID goes first, as the positional argument. The user and the role are passed by keyword as `user_id` and `workspace_role`. The result carries both fields back, so the bot can confirm who was added and in what role.